`event.content_block.type` on a `content_block_start` event tells a Python SDK client which kind of block is opening in a stream from `client.beta.messages.stream(...)`. With threshold compaction (Claude Messages API, beta `compact-2026-01-12`, edit `compact_20260112`), `"compaction"` means summarization of older context has started, while `"text"` marks a text response. The complete summary has arrived once a delta of type `"compaction_delta"` appears.

```python
for event in stream:
    match event.type:
        case "content_block_start":
            block = event.content_block
            match block.type:
                case "compaction":
                    print("Compaction started...")
                case "text":
                    print("Text response started...")
        case "content_block_delta":
            delta = event.delta
            match delta.type:
                case "compaction_delta":
                    print(f"Compaction complete: {len(delta.content or '')} chars")
```